**Apart from what I type and the system prompt, what does Claude Code slip into the conversation for Claude to read?**

It adds system reminders, which are context messages that Claude Code inserts on its own while a session runs. All of these arrive that way:

- your CLAUDE.md files
- your output style's instructions
- any text that a hook returns as `additionalContext`
- the list of skills that are available
- a note that a file Claude edited earlier has changed on disk since then
- the attribution lines for commits and pull requests

Claude reads these next to your messages, and you don't send them yourself.